`/etc/cma-server/` and `/run/cma-server/` are the container paths that replace `/etc/cma-onprem/` and `/run/cma-onprem/` when self-hosted Claude Managed Agents is upgraded from 0.15.0 or earlier on Docker Compose. The change concerns deployments that added their own Compose files or mounts. Two more edits go with it in your own Compose files: the server's service changes from `cma-onprem` to `cma-server`, and relative paths gain a level (`./bin` becomes `../bin`, for example) because the new release keeps its Compose files in `compose`. Make the edits in the new `.env`, `compose.config.yaml`, and Compose files. Without them, the server can't find your files.